A freight broker's quoting bot drops one of its two carrier services. The engineer deletes that carrier's address and token but forgets its settings entry, and requests stop passing validation. A second attempt restores the address and removes the settings entry, which fails too.

Both failures come from the validation rules of the MCP connector, the beta Messages API feature that reaches remote Model Context Protocol (MCP) servers. A server is defined in `mcp_servers`, and its tools are configured by an MCPToolset (`"type": "mcp_toolset"`) in `tools`. The API checks the pairing from each side:

- The toolset's `mcp_server_name` must match a server defined in `mcp_servers`.
- Every defined server must be referenced by exactly one toolset, so zero is invalid and so is two.

Retiring a carrier therefore means deleting both its server definition and its toolset, leaving each remaining server with a single matching toolset.